`litigation-legal` is the litigation plugin in Anthropic's Claude for Legal repository (anthropics/claude-for-legal) on GitHub. It works two surfaces. The in-house/portfolio side handles matter intake, portfolio status, legal holds, outside counsel status and demands. The firm/solo side handles chronology building, claim charts (both patent and civil), deposition prep, privilege log review and brief drafting. As with all Claude for Legal plugins, its output is a draft for attorney review.